Retired accountant Gil planned to get through an AI course by watching the videos on his tablet during breakfast and skipping any setup. He assumed that listening would be enough.

For Claude Academy's course "AI Fluency: Framework & Foundations," watching is only part of the work. Learners need access to a language model, because they practice what they learn throughout the course by working directly with one. The first lesson's setup exercise is estimated at 5-10 minutes. Gil can visit claude.ai and create a free account to use Claude, Anthropic's AI assistant, or he can use another AI chatbot that he prefers. The course activities do not require a paid subscription, and each exercise comes with guidance for people who are new to Claude.